On his first morning with an AI assistant that can work across his files, a grants coordinator types a one-line request about a funding renewal. He knows which folder matters and which dates count, but he mentioned neither.

The Claude Cowork Product Guide from Anthropic addresses this directly: give Claude Cowork the context it needs up front. It draws the line between good and bad prompts in one sentence: "A good Claude Cowork prompt front-loads context; a bad one makes Claude Cowork guess." Front-loading means putting the background into the opening request.

The guide's example prompts show what that context looks like. They name the folder, file, or Slack channel to read, often set a date range, and describe the result wanted. The coordinator can rewrite his line the same way, naming the renewal folder, the period to cover, and the question he needs answered.